During a product launch week, a marketing consultant uses Claude Pro heavily every day. She knows about the limit that covers a few hours of work, but near the end of the week she is stopped again, and she plans to get around it by picking a different model.

She has probably met the second of two limits. The Claude Pro plan has a five-hour session limit and also a weekly usage limit. The weekly one applies across all models, so switching models doesn't give her a separate weekly allowance. Her next reset time is shown in Settings > Usage. If she can't wait, Pro subscribers can enable usage credits to continue beyond the plan's included limits, and the Max and Ultra plans offer individuals more usage than Pro.